**Why the returned scores are always 1, 0.5, 0.33**

A QA tester named Ingrid is checking her team's Claude retrieval service. Every query returns the same score sequence of 1, one half, one third, and she is about to file a bug.

The behavior is expected for `retrieve_advanced`, the Python hybrid search function (semantic plus BM25 keyword search) in the Claude Cookbook guide "Enhancing RAG with contextual retrieval" (September 13, 2024). After fusing the two rankings, it sorts chunks by fused score in descending order and breaks ties by `doc_id` and `original_index`. It replaces each score with `1 / (index + 1)` based on that final order and returns the top `k`. The returned `score` thus shows final rank, not the weighted sum.

```python
sorted_chunk_ids = sorted(
    chunk_id_to_score.keys(),
    key=lambda x: (chunk_id_to_score[x], x[0], x[1]),
    reverse=True,
)
for index, chunk_id in enumerate(sorted_chunk_ids):
    chunk_id_to_score[chunk_id] = 1 / (index + 1)
```

Each key is a `(doc_id, original_index)` tuple.